**How `--` works in the MCP Inspector CLI client**

In the MCP Inspector's CLI client, selected with `mcp-inspector --cli`, the `--` separator puts the target first and the Inspector's options second. Whatever precedes `--` is the server command with its arguments, and whatever follows is parsed by the Inspector. The web and TUI clients use the reverse arrangement.

```bash
mcp-inspector --cli node build/index.js --config /etc/myserver.conf --verbose -- --method tools/list
```

When no `--` appears, the CLI takes as its target only the leading arguments that do not begin with a dash. Any server that accepts flags therefore needs the separator.